A desktop driver that offers any of the keyboard tools `type`, `key` or `hold_key` must be given an approval function at construction in the Anthropic Python SDK. This rule belongs to the beta computer toolset, `computer_toolset_20260801`, whose drivers subclass `BetaAbstractComputerToolset20260801`. With all three keyboard tools disabled, the requirement no longer applies, but a toolset built without the function runs its calls unprompted, so clicks pass with no question asked. The function is supplied as `confirm=confirm` and is called the `confirm` callback.